A transcript that measures 200,000 tokens on Claude Sonnet 4.6 would measure somewhere near 260,000 tokens on Claude Opus 4.7, though the real figure varies with content and workload shape. The gap comes from tokenization. Claude Sonnet 4.6 and earlier models split text with the previous tokenizer, while Claude Mythos Preview and the Claude 4.7 and later models use a newer one that produces about 30% more tokens. That newer tokenizer is also one contributor to their better results across many kinds of tasks.